**I expected to put a region into the Google Cloud URL for listing Claude sessions, the way the AWS hostname has one. What does the address look like?**

On Google Cloud (Anthropic managed), the List Sessions URL uses the location `global`, and the hostname has no region variable. Send the GET request to:

```
https://claude.googleapis.com/v1/projects/$ANTHROPIC_GOOGLE_CLOUD_PROJECT/locations/global/workspaces/$ANTHROPIC_GOOGLE_CLOUD_WORKSPACE_ID/invoke/v1/sessions
```

From left to right, the URL has the host `claude.googleapis.com`, then `/v1/projects/` with your project, `/locations/global`, `/workspaces/` with your workspace ID, and finally `/invoke` followed by the Claude API path `/v1/sessions`. You fill in two values, the project and the workspace ID. List Sessions returns Managed Agents sessions and is a beta endpoint, called with the header `anthropic-beta: managed-agents-2026-04-01`.